**No optional fields in the sample quote request**

Nothing about the car or the driver is optional when Claude calls the quoting tool in Anthropic's Python support chatbot. The vehicle's `make` and `model` are typed `"string"`. The manufacturing `year`, the `mileage` and the `driver_age` of the primary driver are typed `"integer"`. Each property has its own description, and one line marks the whole set as mandatory:

```python
"required": ["make", "model", "year", "mileage", "driver_age"],
```

That line and the five properties sit in a `"type": "object"` structure, which is the `input_schema` of the `get_quote` tool definition.